The value 600 appears at the top of Anthropic's Python async tool loop example for the Claude Messages API, as `MAX_WAIT_SECONDS = 600`. That constant feeds the `max_wait_seconds` field of the final item in the `tools` list, which comes after the two custom tools `run_tests` and `list_packages`. This last item is the wait tool for async tools, named `wait`, with the type `wait_20261101`:

```python
{"type": "wait_20261101", "name": "wait", "max_wait_seconds": MAX_WAIT_SECONDS}
```